Long tabletop campaign guides are what a hobbyist's web service produces with `claude-fable-5-1`. When a guide stops unfinished, the service pastes the partial text into a fresh prompt that says "carry on."

Claude Platform has a feature made for resuming a turn, called Resumable Messages. A response can end with a resumption token, and the service sends a resuming request with that token and the turn's blocks. It is optional: the developer decides whether to enable it for a request. The beta header is `resumption-2026-10-08`, and `claude-fable-5-1` is a supported model.

Some limits bear on that decision. The token arrives only at the end of a response, so a turn's first request can't be resumed if its connection drops. On Amazon Bedrock the beta isn't available in AWS GovCloud, and on bedrock-runtime it works through InvokeModel only, not Converse.